Before a shortlist of designed binders reaches the people who will express and assay it, a reviewer can see how the screen performed on known binders and non-binders of the same target, how each design's developability profile compares with reference proteins, which candidates were set aside and why, and what went unchecked. Each number traces back to the program that generated it. This record is the validation dossier produced by Binder Gauntlet, the de novo miniprotein binder skill in Anthropic's life sciences marketplace for Claude Code.